A URL shaped like `https://<resource>.services.ai.azure.com/anthropic/v1` points PHP code at Claude on Microsoft Foundry. The Anthropic PHP SDK accepts it as `baseUrl`, with `resource` as the alternative, and one of the two is mandatory. For the key, set the environment variable `ANTHROPIC_FOUNDRY_API_KEY` before the client is created. The static method that reads the variable and builds the client is `Foundry\Client::fromEnvironment()`.

```php
use Anthropic\Foundry;

// Key comes from ANTHROPIC_FOUNDRY_API_KEY
$client = Foundry\Client::fromEnvironment(
    baseUrl: 'https://<resource>.services.ai.azure.com/anthropic/v1',
);
```